Tiny departure times on a bus operator's timetable page lead a commuter app's agent to magnify part of the screen. The developer then treats the next click as a position inside the magnified crop, converts it back, and the click misses.

That conversion is the bug. In the browser use tool (`browser_toolset_20260801`) on the Claude API, the `zoom` member leaves the coordinate frame alone. Its `region` parameter is expressed in full-viewport pixels, the space of a regular `screenshot` with the origin at the page's top left. Coordinates that Claude, here `claude-mythos-5-2`, emits after seeing the zoomed image are in that same space:

```json
{ "target": { "type": "coordinate", "x": 612, "y": 388 } }
```

This `left_click` input means the point 612, 388 of the whole viewport. The executor applies no crop offset or zoom factor; only a resize of the full screenshots would call for rescaling.